**Fetching, updating or deleting a single UI state over HTTP**

To inspect the stored data behind one custom component in the email agent demo (anthropics/claude-agent-sdk-demos), send a `GET` request with the state's ID in the path. Changing that data takes a `PUT` request, and removing it takes a `DELETE`. For a state whose ID is `my_state`, the three requests are:

```
GET /api/ui-state/my_state
PUT /api/ui-state/my_state
DELETE /api/ui-state/my_state
```

All three share the route `/api/ui-state/:stateId`, where `ui-state` is singular.